**Q: I remember reading that TELUS got more than $90 million in benefits from its big generative AI projects. Is that right, and were time savings reported too?**

Your figure is correct. Anthropic's customer story about TELUS, the Canadian communications technology company, reported that 47 large-scale GenAI (generative AI) solutions had already driven over $90 million in benefits to date.

Time savings were reported in two forms. Each AI interaction saved 40 minutes because work was completed faster, and the cumulative total stood at more than 500,000 hours saved to date. Both the $90 million and the 500,000 hours are running totals as of the story. The 47 large-scale solutions are listed separately from the 13,000+ custom AI solutions that TELUS team members created across all departments.